**Q: I'm new to data work. Before LLMs came along, how did teams try to let coworkers serve themselves, and what went wrong?**

Anthropic's article "How Anthropic enables self-service data analytics with Claude" (June 3, 2026) describes two traditional approaches, each with drawbacks.

The first makes the data model more accessible to less technical coworkers through wide, denormalized tables. As the business scales, this often produces overlapping views with inconsistent definitions, and it does little for employees who don't want to learn SQL.

The second creates more ringfenced environments for users. These often miss the long tail of business questions, and they lead to metric and dashboard bloat as teams silo their work.